**Decks, emails, and assets that match a company's identity**

To generate a deck, an email, or another asset grounded in how a company actually looks and talks, Claude can draw on that brand's logos, colors, fonts, and voice. One Claude marketplace listing calls those four elements a brand's "full identity" and describes a plugin that pulls them into the user's conversation. The plugin described there is Brandfetch.